Paxton Legal Research, Paxton's connector in the Claude marketplace, lets Claude search several kinds of U.S. legal material: statutes, regulations, rules and case law. It also searches decisions of the EEOC (Equal Employment Opportunity Commission) and the NLRB (National Labor Relations Board). For those two agencies, Paxton's listing specifies indexed decisions, meaning the search covers the EEOC and NLRB decisions that are in the index.